**The 2s wait on a non-interactive first turn**

Up to 2s is how long Claude Code's first turn in non-interactive use waits for certain MCP (Model Context Protocol) servers that are still connecting. The servers that qualify are those named by an `mcp_tool` hook or by `--allowedTools`. Version 2.1.284 made this wait hold even in the case where `CLAUDE_CODE_MCP_STARTUP_WAIT_MS` is `0`.